An engineering manager notices that his developers submit a change and then sit idle or switch tasks while they wait for the first response. He wants to know how much of that wait automation could remove. Anthropic's case study on Graphite, a developer platform, offers one reported figure. Graphite's AI code reviewer, which runs on Claude, made the pull request feedback loop 40x faster, taking it from 1 hour down to 90 seconds. A pull request is a proposed code change submitted for review, and the feedback loop is the time until comments come back. The manager also asks whether this held up at volume. The same case study reported that Graphite supported hundreds of thousands of pull requests across its customer base.